**Locking down settings users shouldn't touch**

To stop people from altering a setting such as `autoModeEnabled` in Claude Desktop on 3P (Claude Desktop using a third-party inference provider), an admin first decides which settings belong in that category and applies them all ahead of the first sign-in. A test device then shows what remains adjustable. Delivery matters, because anything written to the local configuration file is open to user edits. The suitable channels are a bootstrap server, an MDM profile, and the Enterprise Admin Console, though console users must add `forceLoginOrgUUID` in a machine-level managed profile for enforcement.